**December 14, 2026 and existing design projects**

Up to 60 of a user's existing design projects show up in Claude's Artifacts tab, while the projects remain at claude.ai/design until that site shuts on December 14, 2026. The product closing that day is standalone Claude Design. An admin on a Team or Enterprise plan who wants to manage it in the meantime uses Organization settings > Claude Design, since the Design template for artifacts is a different control.